# Monitoring Claude's preserved-thinking checks in production

When a request to Claude replays `thinking` blocks, the API can report what happened to them in the response's `input_transformations`, which appears only when the beta `thinking-binding-controls-2026-08-01` is sent. Reading these entries correctly starts with knowing which check each one comes from.

The model check determines whether the model now answering can read blocks produced by an earlier model. After a mid-conversation model switch it can yield `model_binding_mismatch`. These entries are normal and unbilled, and they call for no harness fix. The prefix check determines whether the conversation before a block has been altered. Its entry, `prefix_binding_mismatch`, is the only one of the two that counts as a harness finding.

How a prefix mismatch surfaces depends on `prefix_mismatch_behavior`. No single default applies, since it differs across models and surfaces. An unset field can mean the check is merely recorded as `thinking_mismatch_allowed`, yet a subsequent request can be rejected with a 400.

The unset case is hard to predict. Apart from Claude Opus 5.6, Claude Sonnet 5.6, Claude Fable 5.2, Claude Mythos 5.2 and Claude Mythos 5.1, a request carrying an edited history with no value set might get the 400 or might not. Bedrock and Vertex add a date rule: accounts and projects that first used Claude there on or after August 31, 2026 are subject to the 400, and older ones might or might not be.

Production code should therefore set `prefix_mismatch_behavior` explicitly and watch either the entries or the 400 responses.